A script that only reads Claude's Slack settings needs a key with the `read:claude_tag` scope, and one that modifies them also needs `write:claude_tag`. The developer asks the primary owner of the Claude Enterprise organization to create it, as an Enterprise Admin API key. Claude Tag, the feature where Claude answers Slack mentions, must also already be connected to an Enterprise Grid or to one or more Slack workspaces. With those in place, the script can call the beta Claude Tag API.